**Command-line work for a map-tile generator**

A hiking app produces map tiles with command-line programs, and its developer wants an agent to run those programs instead of merely suggesting commands to paste. The fit is the `bash` tool in Claude Managed Agents (beta), which runs bash commands in a shell session. It is part of the built-in toolset and is on by default once the agent's `tools` list contains:

```json
{"type": "agent_toolset_20260401"}
```

One detail changes the picture if the app uses async tools. In a session with async tools, the agent calls its tools from scripts, and several scripts can use the shell. A developer planning the tile job for such a session should not assume that only one script issues shell commands.